More than four million news releases, more than three million news photos and over forty thousand world yearbook entries: these are the volumes of material that a Claude marketplace listing claims for one of its news connectors. The archive belongs to Taiwan's CNA (中央社), and Claude reaches it through 中央社新聞 CNA TAIWAN NEWS, a connector that needs an active account.